**Q: Our Claude Enterprise org has HIPAA enabled and Skills are off. Were they banned? How do I get them?**

They aren't banned. Skills are off by default in organizations that have enabled HIPAA, and an Owner can turn them on. The setting is in Organization settings > Plugins & skills, in the "Policy" tab.

Before asking for that, know what enabling them means. Skills in Claude Enterprise are available to use but are not covered under Anthropic's Business Associate Agreement (BAA). Administrators who enable the feature are responsible for ensuring that their workforce uses it in compliance with applicable legal obligations.